**I've got an agent and an environment in Claude Managed Agents. What does the Python call that starts a session look like, and can I give the session a readable name?**

Call `client.beta.sessions.create`, pointing at the existing agent and environment. The `title` parameter names the session, and `resources` attaches items such as a GitHub repository:

```python
import os

session = client.beta.sessions.create(
    agent={"type": "agent", "id": agent.id, "version": agent.version},
    environment_id=environment.id,
    async_tools={"type": "enabled"},
    title="Code review session",
    resources=[
        {
            "type": "github_repository",
            "url": "https://github.com/owner/repo",
            "mount_path": "/workspace/repo",
            "authorization_token": os.environ["GITHUB_TOKEN"],
            "checkout": {"type": "branch", "name": "main"},
        }
    ],
)
```

The `agent` argument shown carries both the agent's ID and its version. The shorter form `agent=agent.id` is accepted too. The model, system prompt and tools are set on the agent object.